**Q: We've signed Anthropic's BAA and want to hook Claude Enterprise up to our other tools, plus use "Ask Your Org." Does the agreement follow the data to those outside services?**

It doesn't. MCPs / Connectors and Enterprise Search, also called "Ask Your Org," are both available to use in Claude Enterprise. However, sending data to third parties through either one isn't covered under Anthropic's Business Associate Agreement (BAA).

The responsibility falls on whoever switches them on. Administrators who enable these features must ensure that their workforce uses them in compliance with applicable legal obligations. Seeing a connector or Enterprise Search available in your organization doesn't mean that data sent to a third party through it has BAA coverage.